A flashcard generator counts every HTTP `200` as a success on its monitoring dashboard, so nobody notices that one school's decks end abruptly. The app streams from `/v1/chat/completions` on the Claude API and bills each school through linked billing, part of the Claude Platform OAuth beta.

Status alone can't reveal this failure. When a streamed reply is cut for `linked_organization_billing_unavailable`, the status is already `200`. The evidence is at the end of the stream: a last `data:` line holding an OpenAI error object with `billing_error` in `error.code`, followed by no `[DONE]` line.

Parse each `data:` line for an error object and count the request as failed on finding one. Match on `billing_error`, because this endpoint puts the error type in `error.code` and doesn't send the more specific code. A reader that waits for `[DONE]` will never see it.